Secondary endpoint results may be treated as exploratory and hypothesis-generating when a study has limited power to detect differences in them. The sample size covers the primary efficacy endpoint alone, and no formal power exists for multiple comparisons across the full set of secondary endpoints. Protocols drafted with Anthropic's clinical-trial-protocol skill, from the GitHub repository anthropics/healthcare, are directed to say so in their sample size determination.